Twenty thousand arXiv paper chunks go into Pinecone 100 at a time, in 200 batches, in the Claude Cookbook's March 14, 2024 Python notebook on Claude RAG (retrieval-augmented generation) agents with LangChain v1. The dataset becomes a pandas dataframe through `dataset.to_pandas()`, since that is easier to work with. For every batch, the code builds lists of `ids`, chunk `texts` and `metadata`, embeds the texts with the LangChain `VoyageEmbeddings` object `embed`, and zips IDs, vectors and metadata together for the index's `upsert` method (pinecone-client 3.1.0):

```python
embeds = embed.embed_documents(texts)
index.upsert(vectors=zip(ids, embeds, metadata, strict=False))
```